# Performance of the Two Zoom Video SDK Rendering Paths

CPU cost separates the two ways of rendering video in the Zoom Video SDK on Windows. The figures and advice here are those of the Windows Video SDK guide in the partner-built Zoom plugin of Anthropic's knowledge-work-plugins repository.

With the Canvas API, the SDK draws to the application's window. According to the guide, rendering then carries zero CPU overhead, all optimization is left to the SDK, and scaling follows window resizing automatically.

The Raw Data Pipe delivers YUV420 frames that the application converts and draws. The guide puts YUV conversion at roughly 5-10 ms for each frame at 720p and tells developers to expect some frame drops at high resolutions. On threading, it says to move conversion off the UI thread. On memory, it suggests considering pre-allocated buffers.

Its pattern for pre-allocation stores an RGB buffer, along with that buffer's width and height, as members of the `IZoomVideoSDKRawDataPipeDelegate` that receives frames. Inside the `onRawDataFrameReceived` callback, the buffer is replaced only when the frame size has changed:

```cpp
int w = data->GetStreamWidth();
int h = data->GetStreamHeight();

// Reallocate only if resolution changed
if (w != bufferWidth || h != bufferHeight) {
    delete[] rgbBuffer;
    rgbBuffer = new unsigned char[w * h * 3];
    bufferWidth = w;
    bufferHeight = h;
}
```

An application can also split the work by running both paths at once. It displays video through `user->GetVideoCanvas()->subscribeWithView(displayHwnd, aspect, resolution)` and processes it through `user->GetVideoPipe()->subscribe(ZoomVideoSDKResolution_360P, processingDelegate)`. For this hybrid arrangement, the guide advises a lower resolution on the processing subscription so that CPU load falls.